The phone skill reference in the Zoom plugin for Claude, `crm-sample-validation.md`, extracts a five-step lifecycle from Zoom's CRM-Sample app:

1. The user authenticates with Zoom OAuth.
2. The server stores the access/refresh token session state.
3. The UI renders the Smart Embed iframe.
4. The UI sends a click-to-call command and listens for events.
5. The backend fetches call history and contact data for CRM views.

The plugin is partner-built and is kept in the anthropics/knowledge-work-plugins repository.